**If a pause covers Friday's 8 PM slot, is that week's job queued for later or simply lost?**

It is skipped and never made up. Scheduled deployments in Claude Managed Agents (beta, header `managed-agents-2026-04-01`) don't backfill triggers missed during a pause. Calling `client.beta.deployments.unpause(id)` clears `paused_reason`, the field that says why the deployment was paused, and resumes from the next scheduled occurrence.

Take a deployment with the cron expression `0 20 * * 5`. Pause it Thursday, unpause it Saturday, and the next scheduled session is the following Friday's. If you still need the skipped week's work, start a session yourself. In Python:

```python
client.beta.deployments.unpause(deployment.id)
client.beta.deployments.run(deployment.id)  # creates a session immediately
```

The manual run would also work before unpausing.